Provisioning and deploying static hosting from an assistant is possible with Porkbun's Secure Static Hosting, and the same assistant can subscribe to signed webhooks. Both tasks are handled by the official Porkbun MCP server, which turns the Porkbun v3 API into tools for AI agents and is offered in the Claude marketplace under the name Porkbun.